**How the lead learns that a teammate finished or failed**

The lead session of a Claude Code agent team hears about each teammate's outcome automatically. A teammate that completes its work and stops reports in with its final answer attached. One whose turn was ended by an API error reports the failure along with the text of the error. Claude Code's agent teams, an experimental feature that is disabled by default, call this mechanism idle notifications.